Creating a server certificate for the proxy and a certificate authority (CA) to sign it is only part of the work in a Claude Enterprise MCP (Model Context Protocol) tunnel. The CA also has to be added to the tunnel, since that is how Anthropic verifies the certificate. The `setup` component does both the creating and the adding, and the credential that it uses for adding the CA is the setup token.